**Deployed to a fresh environment with none of the `ANTHROPIC_GOOGLE_CLOUD_*` variables. Will the client figure things out on its own?**

It may find the project, but it won't find a workspace. With `ANTHROPIC_GOOGLE_CLOUD_PROJECT` missing, the beta SDK client for Claude Models on Google Cloud (Anthropic managed) tries `GOOGLE_CLOUD_PROJECT` next. If that's empty too, it uses the project reported by Application Default Credentials, which works only for credential types that carry a project.

The workspace ID has no such chain. Without one, the client raises an error, with two exceptions: you've set the base URL, or the route needs no workspace, meaning organization-level routes, user profile routes, and routes under `/v1/compliance/`. For Messages calls on a derived base URL, supply the ID:

```bash
export ANTHROPIC_GOOGLE_CLOUD_WORKSPACE_ID="wrkspc_01AbCdEf23GhIj"
```